**Same cloud, different data processor**

Two Claude offerings can run in the same cloud and still differ in who processes the data. Amazon Bedrock has the cloud provider as data processor, while Claude Platform on AWS has Anthropic. Claude Models on Google Cloud splits the same way: the Google managed option belongs to the provider, and the Anthropic managed option belongs to Anthropic. Where the provider processes data, its own retention and compliance documentation covers the equivalent controls. Anthropic is also the data processor for Claude in Microsoft Foundry and for the Claude API (`api.anthropic.com`).